**Added the clock and urgency sentence to my question-answering agent, but most requests feel barely faster. Normal?**

That matches Anthropic's results on Humanity's Last Exam (HLE), a set of expert-written questions with exact answers. The changes were a sentence saying time matters and an elapsed-seconds marker such as `[elapsed 252s]` before each request. For a single Claude Opus 5.5 agent at `medium` effort on the Claude API, the typical question took only 14% less time at a 9% lower cost.

Averages fell much further: time by 43% and cost by 37%. The gap exists because the changes cut a few very long questions short, and those questions weigh heavily in an average. The typical-question figure is a median of per-question ratios, so a few long questions move it far less.